**Q: Do people need to @mention the Claude Cookbook's Slack data analyst bot for every follow-up? And which messages does it skip?**

No second mention is needed, since a reply in the thread continues the existing Claude Managed Agents session. A Bolt for Python handler decides which messages qualify:

```python
@app.event("message")
def on_thread_reply(event, ack):
    ack()
    thread_ts = event.get("thread_ts")
    if event.get("subtype"):
        return
    if not thread_ts or event.get("bot_id") or thread_ts not in thread_sessions:
        return
    threading.Thread(
        target=continue_session,
        args=(thread_sessions[thread_ts], event["channel"], thread_ts, event["text"]),
    ).start()
```

`ack()` confirms receipt to Slack. The handler ignores events with a `subtype` (such as edits and deletes), messages with a `bot_id`, messages outside a thread, and threads missing from `thread_sessions`, the map from thread to session ID. On a background thread, `continue_session` sends the reply to the session and relays the results.